IAM roles for Claude Models on Google Cloud (Anthropic managed) are granted on the Google Cloud project. A role is a bundle of permissions, and the place where it is granted differs from the place where its permissions are checked. The check happens on one of two things: a workspace, or the Anthropic organization.